**The `../claude` binary required by the Claude apps gateway AWS Terraform example**

`../claude`, relative to `examples/gateway/aws/terraform` in anthropics/claude-code, is where the prebuilt linux-x64 `claude` binary must be placed before deploying Claude apps gateway on AWS. It is the Claude Code release binary, and it includes the `gateway` subcommand. For a checksum-verified fetch of the binary, the AWS example's `setup.sh` script has a download path driven by `DIST_URL` and `DIST_SHA256`.